**Which API to use for your own tools on each platform**

A team on Microsoft Foundry, Amazon Bedrock (bedrock-runtime) or Claude Models on Google Cloud (Google managed) defines its own tools for Claude through the Messages API, the only API listed for this on those three platforms. Teams on four other platforms can use either the Messages API or Managed Agents: Claude Models on Google Cloud (Anthropic managed), Claude Platform on AWS, Amazon Bedrock and the Claude API. Model choice imposes no limit, because the feature, called custom tools, is offered on every Claude model.